A few rough sentences about a call, such as the customer's pain point, decision timeline and next step, can become a structured Salesforce draft with Subject, Type, Related To and a Description split into discussion and next steps. Before that drafting begins, the user sees a list of the external meetings from Google Calendar, showing which contact matched and whether each is "Ready to log" or "Needs input". Claude in Chrome, available on all paid plans, produces both the list and the drafts for review.